**Missed `post-session` hooks after a short stop timeout**

Sessions on a Claude Code self-hosted runner go without their `post-session` hook when the host's stop timeout ends while a deferred shutdown is still in progress. The timeout has to cover three parts: the deferral minutes, the post-release grace and the drain. Where the host can't be given that much time, the better choice is to have the runner drain on the first signal. You get that behavior by not setting `--defer-shutdown-max-min`, the deferral flag available in Claude Code v2.1.238 or later. Self-hosted environments are a public beta for Team and Enterprise plans.